**Guarding the read after a tool result**

An agent loop that always pulls text out of the model's next reply can break after moving to Claude Opus 5.6. Take an agent whose user-facing replies go out through a messaging tool: the model calls the tool, the application returns the result, and the follow-up response might hold no text, since the answer already went through the tool. Handle this by testing for the `text` block first and reading it only if it exists.